**Verification techniques behind an AI diligence statement**

An AI diligence statement describes how AI was used in your work and how you verified the result. Several techniques support that verification when you work with an AI tool such as Claude. Ask for sources, and then check them. Run the same question multiple ways and look for consistency among the answers. When the task is based on documents, ask the AI to quote directly from that material rather than paraphrase it.